# Design note: who controls memory in Claude Code settings

Claude Code loads instructions from CLAUDE.md files that belong to users, projects and organizations. Three settings keys show how authority over memory is divided among those parties.

**Organizations can add instructions directly.** The `claudeMd` key is unset by default and works only in managed settings, the settings an organization deploys. It carries CLAUDE.md-style text inside the settings themselves, so no separate file has to be distributed. Claude Code treats the text as a managed memory entry and loads it before user and project CLAUDE.md files. The value is one string, written the way the file would be written, with Markdown allowed and `\n` marking each line break. In `managed-settings.json`:

```json
{
  "claudeMd": "# Engineering rules\n\n- Always run make lint before committing.\n- Never push directly to main."
}
```

**Developers can trim what they load, within a boundary.** Without configuration, Claude Code loads every CLAUDE.md it finds. The `claudeMdExcludes` array, accepted in any settings file, lists glob patterns or absolute paths to skip, and each pattern is compared with a file's absolute path:

```json
{
  "claudeMdExcludes": ["**/vendor/**/CLAUDE.md"]
}
```

This suits a large monorepo where other teams' CLAUDE.md files have nothing to do with your work. Its reach covers user, project and local memory files only. A managed policy CLAUDE.md file cannot be excluded.

**Repositories get conditional control.** The `autoMemoryDirectory` key, which relocates the directory used for auto memory, is allowed in user, project, local and managed settings. Because a cloned repository can bring its own `.claude/settings.json` or `.claude/settings.local.json`, a value from either of those files takes effect only under the same workspace trust rule that Claude Code applies to hooks.